**Claude Corps: Structure and Purpose**

Claude Corps is an Anthropic program that places early-career, AI-trained people, called fellows, inside mission-driven nonprofit organizations. Each fellowship is fully funded and lasts 12 months. During that year a fellow works full-time and in person on real projects at the nonprofit, which is known as the host organization.

Anthropic starts from an observation about the nonprofit sector: many nonprofits want to do more with AI, but not all of them have the resources or support to realize its benefits on their own. The program's goal has two parts. For the organizations, it aims to amplify the work that nonprofits are already doing. For the fellows, it aims to equip the next generation of talent to put AI to work for the greater good. Anthropic also describes Claude Corps as part of its broader commitment to extend AI's benefits beyond the tech sector.

Running the program involves more than one organization. Anthropic funds and manages Claude Corps in partnership with CodePath. CodePath serves as the employer of record for fellows, meaning that it is the organization that formally employs them while they work at their host nonprofits. Social Finance is the other partner that Anthropic names, alongside CodePath, in running the program.